**I tried to guess region codes for `inference_geo` on my Claude Managed Agents agent. What does it really accept?**

There are two values, `"us"` and `"global"`. The setting pins the geography that serves the agent's model requests, and it belongs in the `model` config object rather than the plain-string shorthand. An agent created in Python with this `model` value has its model requests pinned to `"us"`:

```python
model = {"id": "claude-opus-5-6", "inference_geo": "us"}
```

Agent create isn't the only place where it takes effect. If you start a session with `agent` set to `agent_with_overrides` and include `inference_geo` in that session's `model` override, it is applied there as well. Managed Agents is a beta feature, and the SDK methods are under `client.beta`.